Only some of a Contributor's patent claims are licensed when they contribute to the Anthropic SDK for Rust: those they can license that are necessarily infringed by the Contribution alone or combined with the Work (the Anthropic product) it was submitted to. For those claims, Anthropic, PBC and recipients of its software may make, have made, use, offer to sell, sell, import and otherwise transfer the Work. The terms are worldwide, perpetual, non-exclusive, royalty-free and no-charge. This grant, irrevocable apart from what it states itself, is section 3 of the Individual Contributor License Agreement v2.2.